**Describing tool arguments without writing a schema**

A weather tool for Claude needs one required argument, a city, with a short description. With the Anthropic Go SDK's tool runner (beta), the developer doesn't write that input schema out by hand. Declaring a struct and annotating its fields is enough, because schema generation is automatic. The annotation that carries `required` and `description=...` is the `jsonschema` struct tag:

```go
type GetWeatherInput struct {
    City string `json:"city" jsonschema:"required,description=The city name"`
}
```

This struct then serves as the input type of the handler passed to `toolrunner.NewBetaToolFromJSONSchema`.